**Q: How do I limit which inference geos a new Workspace may use? I tried to picture it as a single on/off flag, but I can't find one.**

It isn't a flag. In the Claude API's Create Workspace request (`POST /v1/organizations/workspaces`), the permitted inference geo values are set by `allowed_inference_geos` inside `data_residency`. It takes one of two forms: the string `"unrestricted"`, which allows all geos and is the default, or an array of specific geos chosen from `"global"` and `"us"`. To permit only `"us"`:

```json
{
  "name": "Search Team",
  "data_residency": {
    "allowed_inference_geos": ["us"],
    "default_inference_geo": "us"
  }
}
```

The example also sets `default_inference_geo`, because that value must be a member of the array and otherwise defaults to `"global"`.